`scope` and `source` in a List Effective Spend Limits row share the same seven possible types. They are `user` (with `user_id`), `seat_tier` (with `seat_tier`), `rbac_group` (with `rbac_group_id`), `organization_service` (with `service`), `organization`, `workspace` (with `workspace_id`, selecting one workspace of a Claude Console organization) and `usage_tier`. The Claude API endpoint itself, `GET /v1/organizations/spend_limits/effective`, is supported for Claude Enterprise organizations only.